Kwame is adding a feature to a partner portal so account managers can see how a proposed change would alter a customer's offer before sending it off. Since the feature only shows a preview, he assumes a read permission is enough.

For Zoom Commerce quotes, the preview sits under the write scope. The Zoom plugin for Claude (anthropics/knowledge-work-plugins, `skills/oauth/references/granular-scopes.md`) lists the granular OAuth scope, meaning the permission string, for each endpoint of the Quote API. Getting all quotes for a Zoom partner and getting quote details by quote reference ID use `zoom_commerce:read:quote:admin`. Four endpoints use `zoom_commerce:write:quote:admin`: creating a subscription quote, updating one, submitting one for provisioning, and previewing delta quote metrics and subscriptions in a quote.

Kwame's preview feature therefore calls for `zoom_commerce:write:quote:admin`, while a page that merely lists existing quotes calls for the read scope.